Workspaces on Claude Models on Google Cloud (Anthropic managed) own Agent Skills but do not control access to them. Each Skill, a reusable set of instructions and resources for Claude, belongs to one workspace. An IAM role, however, applies to every workspace in the Google Cloud project, so workspaces don't separate who can read, use or manage Skills. To give people separate access, use separate Google Cloud projects.